The URL change test applies to a Keycloak realm that accepts workload authorization grants from a self-hosted Claude Managed Agents deployment. Each client scope has an **Audience** mapper that holds the MCP server's URL. The administrator changes that URL in every scope's mapper and has the test agent, whose user holds every scope's role, call a tool. The session's deployment log must show `did not accept`. Among the tests for accepting grants, this one covers the test with another audience.